**Q: I added `.claude/teams/teams.json` to our repo to predefine our Claude Code agent team, and nothing picks it up. Should I edit the config in my home folder instead?**

Neither approach works. Claude Code's experimental agent teams have no project-level team config, so `.claude/teams/teams.json` isn't recognized as configuration, and Claude treats it as an ordinary file.

The real config, `~/.claude/teams/{team-name}/config.json`, isn't yours to write either. Claude Code generates it automatically at session startup and updates it as teammates join, go idle, or leave. It holds runtime state such as session IDs and tmux pane IDs, so don't create or edit it.

For reusable teammate roles, write subagent definitions, then name one when asking for a teammate:

```text
Spawn a teammate using the security-reviewer agent type to audit the auth module.
```